After the Admin API turns down a command you ran with the `ant` CLI while connecting a Google Cloud Storage bucket as customer-owned storage (Enterprise Frontier Safeguards on Claude Platform, in beta), the information to inspect is already on screen. The CLI outputs the response body in full. Within it, follow `error`, then `details`, then `error_code`, which is the path `error.details.error_code`.